# Decision Guide: Can Work Proceed in the `legal-clinic` Plugin?

Anthropic's `legal-clinic` plugin supports law school clinics, and its `cold-start-interview` skill performs the one-time setup. The skill contains several points where setup stops or use is restricted. These questions identify them.

**Is the person running setup the supervising attorney?**
- If yes, setup continues. The attorney must be licensed and supervising students under the jurisdiction's student practice rule for the setup to be valid.
- If the person is staff or an administrator, the skill tells Claude to stop the interview. The supervising attorney should be asked to run `/legal-clinic:cold-start-interview`.
- If the person is a student, the same stop applies. The student's command is `/legal-clinic:ramp`, which handles onboarding each semester.

**Does the clinic handle matters with heightened confidentiality?**
- The skill names immigration, criminal defense, domestic violence, family and some civil rights matters as carrying confidentiality and security expectations above the baseline. It cites three risks: exposure to adversaries, subpoenas, and the safety of survivors.
- The clinic confirms whether any of its practice areas needs additional safeguards. The skill's examples are restricting which facts enter a session, redacting more, and not using the plugin for a given case type at all.

**Is any ethical precondition still open?**
- Heightened confidentiality is one of the ethical and confidentiality preconditions that the skill raises at the start of setup, and Claude is to capture the professor's answers to them.
- If one is unresolved, Claude is to flag it in the plugin config. The flag comes with a note that students should not use the plugin on real client matters until the item is resolved.